**My free time comes in short gaps between experiments. Are the lessons in Claude Academy's AI course for scientists long lectures that I'd have to block out an hour for?**

They are short. Each lesson of AI Fluency for Scientists, a beta course on Claude Academy, takes 2 to 7 minutes, so a single lesson fits into a brief gap. The format is also mostly practical: the majority of lessons are hands-on exercises that you do in Claude. One example is the lesson "See how scientists are using AI," which runs 3 minutes and has you start a chat on claude.ai and try a prompt about your own field. All 40 lessons together take about 3 hours.